So that exporting the artboards of one canvas page yields exactly one document, each document in a lesson gets a canvas page to itself, plainly named along the lines of "Student materials", "Observation template" or "Lesson plan". An artboard here is a single printed sheet. The order of work is fixed as well. Settings come first (the ordered artboard list, the canvas pages, and the opening page, set to the first document's), then artboards in one batch per document. Claude gets this plan from `rendering/claude-artifact.md` in the `k12-lesson-plan-creation` skill of anthropics/k12-teacher-skills.